`block.thinking` returns the content of a `:thinking` block in the Anthropic Ruby SDK, and `block.text` does the same for a `:text` block. After requesting adaptive thinking from Claude Opus 5.6, loop over `message.content` and let `case block.type` choose the right method for each block.

```ruby
message = client.messages.create(
  model: :"claude-opus-5-6",
  max_tokens: 16000,
  thinking: { type: "adaptive" },
  messages: [{ role: "user", content: "Solve: 27 * 453" }]
)

message.content.each do |block|
  case block.type
  when :thinking then puts "Thinking: #{block.thinking}"
  when :text then puts "Response: #{block.text}"
  end
end
```